A game studio's localization plugin had a new build waiting for its content scan when a developer switched translators back to an older build. Hours later the developer wondered why the new build never went live, and whether it had been lost.

In the Claude Enterprise Plugins API, every successful change of the served version, made with `POST /v1/organizations/plugins/{plugin_id}`, cancels any wait. The version that was waiting for its content scan is not removed. It stays stored, but it is served to members only if someone chooses it.

To release the build, the developer finds its ID with `GET /v1/organizations/plugins/{plugin_id}/versions` and sends that ID as `served_version_id` in another `POST` to the plugin, using the `write:plugins` scope. When content scanning is on, the chosen version must be one that members can be served.